Nikhil's lecture-capture bot can fail in two ways: the professor has not arrived yet, or the connection drops halfway through class. He wonders whether one waiting rule should handle both.

The C++ `BotConfig` struct in the Zoom plugin's Meeting SDK Bot (Linux) guide uses a separate strategy for each:

```cpp
int join_retry_attempts = 5;
int join_retry_interval_ms = 60000;
int reconnect_max_attempts = 3;
int reconnect_base_delay_ms = 2000;
```

Join retries cover waiting for the owner to be present. They default to 5 attempts at a constant 60-second interval. Mid-meeting reconnection covers network failures. It defaults to 3 attempts with exponential backoff, where each delay doubles from a 2-second base: 2s, 4s, 8s. For a missing professor, Nikhil's bot would try again every minute. For a dropped connection, it would retry within seconds and wait longer each time. All four values are customizable.